"Claude with Amazon Bedrock" is a Claude Academy course that runs 8 hours. Its subject is integrating and deploying Claude through Amazon Bedrock. The course covers API implementation, tool use, RAG (retrieval augmented generation) pipelines, agents, and production-ready applications on AWS, and it is aimed at developers who want AI features in their apps.